# Threads in a Managed Agents Session

In Managed Agents on the Claude API, a session is divided into execution threads. Every session has exactly one primary thread, and beside it there can be any number of child threads, including none. A program that wants to look at one of these threads on its own calls the beta endpoint Get Session Thread:

```
GET /v1/sessions/{session_id}/threads/{thread_id}
```

One call retrieves one thread. The response is a `BetaManagedAgentsSessionThread` object, the API's representation of an execution thread within a `session`.

The example 200 response for this endpoint has twelve top-level fields, which fall into a few groups:

- **Identifiers:** `id`, `session_id`, `parent_thread_id` and `workflow_run_id`
- **Object kind and state:** `type` and `status`
- **Timestamps:** `created_at`, `updated_at` and `archived_at`
- **Nested objects:** `agent`, `stats` and `usage`

The sample values help with recognising a thread object in a log. Its `type` is `"session_thread"`. The thread's own `id` begins with `sthr_` (the sample is `sthr_011CZkZVWa6oJjw1rgXZpnBt`), while the `session_id` begins with `sesn_` (the sample is `sesn_011CZkZAtmR3yMPDzynEDxu7`). The sample thread's `status` is `"idle"`. Three of the twelve fields hold `null` in that example: `archived_at`, `parent_thread_id` and `workflow_run_id`. A client that parses thread objects therefore has to accept `null` in those three places.